Two weeks into the spring term, Owen drops tax and picks up evidence. He set up his Claude study tool in the fall by answering a full round of questions about himself and handing over his materials, and he does not want to repeat all of that for one swapped course.

The Law Student plugin in the Claude marketplace has a skill named customize for this case. It offers guided customization of the law-student study profile, so that a student can change one thing without re-running the whole cold-start interview, which is the plugin's about-you interview and materials intake. Adjustable items in the listing include current classes, learning style and outline preferences. Owen would use customize to update his current classes, and he could use it again later if he wanted a different learning style.